**In Claude Code, do `/fork`, compaction, or resuming a subagent throw away cached context? I've been avoiding all three out of caution.**

Each involves a request that can read a prefix (the start of a request) cached earlier.

* **Copying a session with `/fork`**: the copy gets its isolation instruction as a message at the end of the copied conversation, so the prompt cache the original conversation built stays intact.
* **Compaction**: the summarization call uses the same prefix-sharing approach. This describes the call that produces the summary. Compaction still counts among the actions that invalidate the cache, and the project context layer changes after `/compact`.
* **Resumed subagents**: when Claude resumes a subagent, the first request of the resumed run can read the cache that the original run warmed.